**`analytics.user_usage_report.list` and `analytics.user_cost_report.list` (Anthropic Python SDK, beta)**

`client.beta.organization.analytics.user_usage_report.list(**params)` is a beta method of the Anthropic Python SDK that performs GET /v1/organizations/analytics/user_usage_report and returns `SyncReportPageCursor[BetaAnalyticsUsageUsersItem]`. Its cost counterpart, also beta, is `client.beta.organization.analytics.user_cost_report.list(**params)`, which performs GET /v1/organizations/analytics/user_cost_report and returns `SyncReportPageCursor[BetaAnalyticsCostUsersItem]`. The item type names put `Usage` or `Cost` before `UsersItem`.

```python
user_usage = client.beta.organization.analytics.user_usage_report.list(**params)
user_cost = client.beta.organization.analytics.user_cost_report.list(**params)
```